**Where the AWS region goes when listing memory versions**

The AWS region belongs in the host name, between `aws-external-anthropic.` and `.api.aws`, when a request asks for a memory store's recorded changes through AWS. This host replaces `api.anthropic.com`, and the path `/v1/memory_stores/$MEMORY_STORE_ID/memory_versions` follows it unchanged. The resulting address, shown below with shell variables for the region and the store ID, is the beta List Memory Versions endpoint on Claude Platform on AWS.

```
https://aws-external-anthropic.$AWS_REGION.api.aws/v1/memory_stores/$MEMORY_STORE_ID/memory_versions
```